# Questions from operators of a self-hosted Agent Proxy

These answers cover Claude Code runners, which run sessions, when they work through a self-hosted Agent Proxy.

**Our runner logs `refused the connection (no readable reply)`. Where do we start?**

That line, like `on the way through the self-hosted agent proxy at`, can come from a runner that registers or polls through the proxy. Treat both as you would a runner that can't reach the proxy: check the connection, the TLS certificate, and the runner's certificate authority (CA) and client certificate files.

**The runner says it couldn't use its CA or client certificate files. What should we inspect?**

Confirm that every one of those files is valid PEM. Also confirm that the client key and the client certificate match.

**Can we allow all internal traffic to the proxy so that runners get through?**

Such a rule can open the proxy's listener to the whole network. Allow only the source range that the runners really use.

**The outage is over, so why are sessions still queued?**

With a small fixed fleet of runners, sessions can stay in the queue after all of the runners have failed them. Replace a runner, but only after the proxy is back or the certificates are fixed.

**Can one session cause `proxy unavailable: the Anthropic API could not be reached`?**

It can. When sessions behind your proxies send an unusually high number of requests, Anthropic can refuse the proxy's calls, and a session stuck in a loop is one way that happens. Stopping that session is the fix.